**Q: What happens to my NCR, and to a close request, if the Artifact tools aren't available in the session?**

The nonconformance report (NCR) itself is unaffected. What changes is the Quality Register, the page where the `ncr-writeup` skill in Claude for Manufacturing tracks NCRs run through the plugin. Without the `Artifact` or `ArtifactData` tools, the skill offers the Quality page in the conversation instead, showing that one NCR only, along with the line "The Quality Register was not updated."

A close request made in that state is not recorded, and the reply says so plainly. The skill never reports an NCR as closed when the close was not written.